Anton's Rust inventory tool asks Claude for structured output, meaning a response parsed into a Rust type, that includes a stock count. The field is a signed integer, but he marked its schema as unsigned and relied on that to keep negative counts out:

```rust
#[schemars(with = "u32")]
count: i32,
```

Version 0.2.0 of the Anthropic SDK for Rust, released on 2026-12-16, changed how this behaves. As a performance improvement in its helpers, the SDK began parsing a structured output only once if its type has no limits. One result is that a signed field whose schema is unsigned, such as an `i32` with `#[schemars(with = "u32")]`, accepts a negative number if the type has no other limits.

Anton's type has no other limits, so from 0.2.0 the attribute alone does not reject a negative count, and he has to guard against it another way.